Shedding of `event_delta` events can happen when the Claude Managed Agents (beta) server is under load. These events carry live-preview text for an `agent.message` that the model is still generating. Once the server sheds them for an event, the client has a contiguous prefix of the text and receives no more deltas for that event. The buffered `agent.message`, emitted after the model request finishes, is unaffected and arrives complete. Because an accumulated preview may be cut short this way, never treat it as final.